What does an agent's shell see when a third-party API token is supplied the first-class way in a Claude Managed Agents cloud environment? It sees a stand-in value, an opaque placeholder, and the swap to the true token happens on the outbound request, at egress. The agent can call the API or run the CLI without the secret being visible to it. This behavior is not yet available in self-hosted sandboxes. It comes from storing the secret as a vault `environment_variable` credential.